Prompts and personal data can end up in the logs of a Rust program that runs Anthropic's public beta `anthropic` crate at `trace`, because at that level the crate writes out request bodies and non-streamed response bodies. Redaction there removes only known secret JSON fields. To keep the rest of the crate's logging while dropping the bodies, use the filter below, whose last part disables the responsible target, `anthropic::http::body`.

```text
info,anthropic=trace,anthropic::http::body=off
```